**Q: First time submitting a remote MCP server as a Claude connector. The portal wants to know how users reach my server. What am I choosing between?**

That question is the **Connection** step of the Claude connector submission portal, and it gives you three options:

- **Universal URL**: one address serves everybody, and every user connects to it.
- **Multiple URLs**: you supply a fixed list of labeled URLs, for example one per region, and each user picks one from the list when connecting.
- **URL pattern**: each user types in their own URL when connecting, and Claude accepts it only if it matches an anchored regular expression that you provide.

A listing that uses Multiple URLs or a URL pattern needs the **Verified** label before it can be published, and its review takes longer.